Mei's team normally routes their terminal coding assistant through Amazon's cloud. She tries to send a note from her shell to a task she started in the browser and gets `Cloud sessions aren't available with Amazon Bedrock.`

From `claude --cloud <session-id>`, the error `Cloud sessions aren't available with <provider>.` means Claude Code is configured for a third-party provider. The message fills in the label the configuration uses, such as `Amazon Bedrock` or `Google Vertex AI`. The fix is to remove that provider's configuration and sign in with an Anthropic account. For Mei's Bedrock setup, that looks like this:

```bash
unset CLAUDE_CODE_USE_BEDROCK
claude auth login
claude -p "your message" --cloud <session-id>
```

Cloud sessions need a claude.ai sign-in, so she uses her claude.ai account at the login step.